Technical writer Rosalind occasionally reviews changes to code samples. On the last tool she tried, she could not tell that lines were clickable, lost track of where she had commented, was unsure that copying had worked, and could not fix a typo afterwards.

The playground skill's diff review template, in the playground plugin of the GitHub repository anthropics/claude-plugins-official, lists four interactive features that match those complaints. A hover hint shows a "Click to comment" tooltip when the pointer is over a line. A comment indicator puts a 💬 badge on lines with saved comments. A toast notification, which is a brief pop-up message, reads "Copied to clipboard!" on copy. The template also says to allow editing previously saved comments.

On a playground page built with these features, Rosalind can find her remarks by their badges, correct one, and see confirmation when she copies.